An application security analyst at a travel company worries that planted instructions could hijack an AI agent, that its tools could be tampered with, or that data could slip out while it works. She wants to know what is meant to catch these problems as the agent runs. The description of "Claude on Google Cloud: Monitoring and Securing Agents at Scale", a technical webinar from Anthropic and Google Cloud, points to Model Armor. It says Model Armor is designed to detect and block three threats at runtime: prompt injection, tool poisoning, and data leakage. The wording is "designed to", which describes the purpose of Model Armor. How it does this is one of the listed learning topics in the session, which the analyst can watch on demand as a rebroadcast of the June 24 event.